`claude-opus-4-1` and other Claude Opus 4 or Opus 4.1 model IDs don't select those versions by default when you start a Claude Code session on the Anthropic API. Such a session runs on the model that the `opus` alias resolves to, which is Opus 5.6 on the Anthropic API, though aliases update over time. Run `/status` in the session to see which model you're on.